**Where's the complete Claude price list? I need batch and caching rates, not only input and output.**

Use the Claude Platform Pricing page at https://platform.claude.com/docs/en/about-claude/pricing. It holds the full price list for Claude models, including batch discounts and prompt caching rates.

Batch API requests are 50% off. Cache read prices need a lookup per model, because no single figure holds for all of them. On Claude Opus 4.8, a cache read costs $0.50 per million tokens, which is 10% of the $5 base input price. Claude Opus 5.6 charges 5% of its base input price for cache reads, and Claude Fable 5.2 charges 2.5%. Check the Pricing page for the exact model that you plan to run.